`mcpPersistentAlwaysAllowEnabled` is a managed-configuration key of Claude Desktop on 3P (third-party deployments), shown in the app as "Allow persistent tool approvals". It is a boolean, defaults to `true`, and has been available since version 1.24012.9. While it is on, the app offers the persistent "Always allow" approval options for MCP (Model Context Protocol) tools. An administrator who disables it keeps tool approvals per-call or session-scoped only.